Three months ago an IT administrator at a logistics company gave one analyst a special spending allowance in their Claude Enterprise organization. The crunch is over, and the analyst should go back to the same rules as her teammates. The administrator's plan was to look up the team's number and copy it onto her account by hand.

The Claude API's beta Delete Spend Limit endpoint makes the copying unnecessary. For Claude Enterprise, `DELETE /v1/organizations/spend_limits/{spend_limit_id}` removes a per-user override, meaning a limit set for one member, and that member then falls back to any inherited spend limit at that period. He passes the ID of the analyst's override as `spend_limit_id`.

The endpoint's reach in Claude Enterprise ends there. Seat-tier, group and organization-level spend limit rows cannot be deleted through it, so it will not remove the team's shared limit.